**Sending events to a Claude Managed Agents session**

A Claude Managed Agents session, part of a beta API that requires the `anthropic-beta: managed-agents-2026-04-01` header, receives input as events. The SendEvents request body is a JSON object whose `events` key holds an array. A plain user turn looks like this:

```json
{
  "events": [
    {
      "type": "user.message",
      "content": [{ "type": "text", "text": "Hello" }]
    }
  ]
}
```

The same envelope carries system-level context. Setting an event's `type` to `"system.message"` appends that context to the session, where it holds for the current turn and for the turns that follow.

```json
{
  "events": [
    {
      "type": "system.message",
      "content": [{ "type": "text", "text": "Keep replies under ten lines." }]
    }
  ]
}
```

Support for `system.message` depends on the model. These models accept the event:

- Claude Fable 5.2, Claude Fable 5.1 and Claude Fable 5
- Claude Mythos 5.2, Claude Mythos 5.1 and Claude Mythos 5
- Claude Opus 4.8 and later
- Claude Sonnet 5.5 and later
- Claude Haiku 5.5

Claude Sonnet 5 is not among them. The platform tests for support by looking only at the agent's primary model, so that is the one model a developer needs to compare with the list. An agent whose primary model is Claude Opus 4.8 passes the check, while an agent whose primary model is Claude Sonnet 5 does not.

In the Python and TypeScript SDKs, events go out through `client.beta.sessions.events.send`, and the SDK adds the beta header automatically.